**Flexport plugin: quote and pricing tools**

Flexport's Claude marketplace plugin includes six tools for quotes and pricing, each starting with `rates_`:

- `rates_browse_quote_requests`
- `rates_get_quote_details`
- `rates_get_quote_request_details`
- `rates_request_rate`
- `rates_search_instant_price`
- `rates_evaluate_total_price_from_instant_price_search`

Three of the names mention quotes or quote requests, one mentions requesting a rate, and two mention an instant price. The plugin's listing says that it helps users review quote requests and pricing and request rates.